A rotation student opens a fresh notebook with a file called `multiome.h5mu` and no idea which libraries to import or how the two measurements are stored inside it.

The MultiVI workflow in the scvi-tools skill of Anthropic's bio-research plugin starts with four Python packages: `scvi`, `scanpy`, `mudata` and `numpy`. MultiVI is a model for RNA-seq and ATAC-seq taken from the same cells, and the recommended input format is MuData, which holds one AnnData object per modality.

```python
import scvi
import scanpy as sc
import mudata as md
import numpy as np

mdata = md.read("multiome.h5mu")

print(f"RNA: {mdata.mod['rna'].shape}")
print(f"ATAC: {mdata.mod['atac'].shape}")
```

After loading, `mdata.mod['rna']` is an AnnData with the RNA counts and `mdata.mod['atac']` is an AnnData with the ATAC counts. Printing both shapes shows the student how large each modality is.